An engineer planning how customer requests will reach Claude under Enterprise Frontier Safeguards (EFS), which keeps safety data in a bucket that the company or its customer holds, has one API to design around. That holds whether the product runs on the Claude API, on Claude Platform on AWS, on Amazon Bedrock (bedrock-runtime), or on Claude Models on Google Cloud in its Anthropic managed or Google managed form. The models differ by platform, but the beta status and the API do not: in each case it is the Messages API.